**Troubleshooting: people who signed up with Claude have no way through your login page**

*Applies to:* remote MCP connectors with a Verified listing that offer Claude as a sign-in option, a beta feature.

**Symptom.** A person created an account by selecting **Continue with Claude** while adding your connector. Later they reach the login page on your authorization server and find only a password form and your older login options.

**Cause.** The login page has no Claude button. An account created through Claude has no password with your product, so the password form cannot help this person. That is the reason the login page button is required.

A team can end up here by handling only `idp_hint=claude`, the parameter that Claude sends when a person chooses to sign in with Claude. Redirecting those requests directly to Claude's approval page is allowed, and no separate page has to exist for them. The redirect, however, acts only on requests that carry the parameter. It puts nothing on your login page.

**Fix.**

1. Add a Claude button to the login page, next to the other login options.
2. Take the button's HTML and CSS from the Claude buttons page in Anthropic's documentation. The logo file and the colors are there too.
3. Keep the redirect for `idp_hint=claude` if it suits you. It does not need to change.

**Also check.** While an OAuth app is in testing, the login page's button is shown only to test users. It has to be shown to everyone when you submit the sign-in option for review, so confirm that a test-only condition was removed at that point. Confirm too that your product and your connector use one OAuth app, since each app gives a person a different `sub` identifier and two apps can lead to two accounts.